# Troubleshooting: Auto mode is missing, or your rules are ignored, in Claude Desktop on 3P

Auto mode has a safety classifier review Claude's actions and block risky ones. These entries cover the configuration causes when it doesn't show up or doesn't follow your rules.

**Code sessions offer Auto mode, but tasks don't.** This is what happens when `autoModeEnabled` isn't set. Set it to `true` to offer the mode in tasks in the Claude tab as well.

**A new Code session didn't start in Auto mode.** With `autoModeEnabled` unset, new sessions start in Auto mode only if the user hasn't already chosen another mode and no Claude Code `permissions.defaultMode` applies. Check both.

**Neither tab shows the mode.** Look for `autoModeEnabled` set to `false`, which removes Auto mode from both tabs.

**`autoModeEnabled` is `true`, yet Code sessions have no Auto mode.** Check for a separately deployed Claude Code managed-settings file that sets `disableAutoMode` to `"disable"`. In Code sessions, that setting turns the mode off no matter what `autoModeEnabled` says.

**Auto mode vanished after a rules edit.** The `autoModeRules` key holds your organization's classifier rules, and Claude Desktop turns Auto mode off when it can't read the value. A misspelled member does this, and so does JSON longer than 16,384 characters. The mode stays off until you correct the value.

**The rules have no effect on some devices.** Find out where those devices get their configuration, because `autoModeRules` has to be set there. A device on the Enterprise Admin Console's configuration disregards the key from the other sources, so set it in the admin console for those devices.